After hearing that a desktop app had shut down, a materials engineer worries that the program on his work laptop is about to stop. He uses it for everyday chats with Claude, and he does his research work in some of those chats.

He is mixing up two apps with similar names. The Claude desktop app is the app for using Claude on a computer. The Claude Science desktop app was a separate program, and that is the one that closed. Since he opens Claude Science in a chat inside the Claude desktop app, he is using the current Claude Science, the part of Claude that adds tools for scientific research to chats on web, desktop, and mobile. He would have had the closed product only if he had downloaded a separate app called Claude Science or run its install command on Linux.